**Thorough reasoning and a carried-over allowance in one request**

To ask `claude-opus-5-6` for high reasoning effort while resuming a token countdown after client-side compaction, put both settings in one object. With the Python SDK:

```python
import anthropic

client = anthropic.Anthropic()
tokens_spent_so_far = 45000  # usage of removed messages

with client.beta.messages.stream(
    model="claude-opus-5-6",
    max_tokens=128000,
    output_config={
        "effort": "high",
        "task_budget": {
            "type": "tokens",
            "total": 128000,
            "remaining": 128000 - tokens_spent_so_far,
        },
    },
    messages=compacted_messages,
    betas=["task-budgets-2026-03-13"],
) as stream:
    response = stream.get_final_message()
```

Here `compacted_messages` is your rewritten history, and the spent figure is tracked by your own code. The shared object is `output_config`, where the beta `task_budget` setting sits next to `effort`.